Before writing any tests for his cookware shop's back-office assistant, Dmitri wants to settle what a test looks like and what it may check. Step 1 of the commerce-builder plugin's `/author-commerce-evals` command covers this. Claude shows the case shape defined in the commerce-evals skill, filled in with one example drawn from Dmitri's own catalog. The two then agree which of the case's `expected` fields the suite will use, each scored as the skill's scorer list says. The choice follows the role: a merchant suite uses the staged-change fields, and a shopping suite uses the cart fields. Because Dmitri's assistant is a merchant agent, his suite takes the staged-change fields. The command also says to keep the vocabulary to what the agent exposes.